**Paths in turn-scoped content errors: message or block**

Turn-scoped system messages (Claude Messages API beta, `clear_at: "next_user_message"`, header `mid-conversation-system-clear-at-2026-08-21`) have three errors for content they cannot carry:

```text
messages.3: a turn-scoped system message supports text blocks only (clear_at: 'next_user_message')
messages.3: output_config is not permitted on a turn-scoped system message (clear_at: 'next_user_message')
messages.3.content.0: cache_control is not permitted on a turn-scoped system message (clear_at: 'next_user_message')
```

The first two name the whole message. The third goes one level deeper and names the content block that holds `cache_control`, here block 0 of message 3. All three share the same parenthetical ending.